Low pull frequency can slow down a pull-based Claude ticket router. In the pull-based design, your code fetches the latest tickets on a given schedule and routes them at pull time, so a new ticket waits for the next pull before it is routed. If pulls are spaced too far apart, routing might be overly slow. Pulling too often has its own cost, since it might make unnecessary calls to the support ticket system.